Canva, the design and collaboration platform, chose not to lock in a single AI vendor for its workforce. Anthropic's customer story about Canva says the company deliberately created an ecosystem of AI tools to offer its employees. Samantha Garrett, who heads Canva's internal AI Solutions team, gave the reasoning: "We knew there would be rapid developments in different tools that would benefit different groups. We wanted to provide room for experimentation."